Two-step verification by text message, which asks for a texted six-digit code when signing in to Claude, is available on five plans: Free, Pro, Max, Ultra, and Team. Two groups are excluded. Users in an organization on the Enterprise plan can't set it up, and neither can users whose organization requires single sign-on (SSO) for their email domain. A user in either group who tries anyway sees a message explaining this after clicking "Text me a code."